The Cyber Verification Program, an Anthropic program that gives approved organizations more access, has access levels that are turned on per account. They apply to each linked AWS account or Google Cloud project, meaning one that the organization has proved it administers. Once approved, open the program's page in the Verification Portal and use **Access on linked accounts**. The portal can ask for billing details first, and a change can take some time to reach the account. With Enterprise Frontier Safeguards (EFS), some platforms need different steps.